**Q: What does Cyera's AI lead actually look for when he compares models, and how did Claude do?**

Joe Tustin, Cyera's Principal Technologist for Applied AI, said in Anthropic's case study that he tests as many models as possible. He watches two things: how a model keeps the thread through a task, and how it behaves at a crossroads. In his words, "does it take the distraction bait or evaluate when to stop?" His verdict was that "Claude holds context, follows instructions, and has been consistent as my daily driver." This is his own assessment from hands-on testing. That remark names no model version, although in the same case study he singles out Claude Opus 5 when discussing training data.